**Q: I committed `vimInsertModeRemaps` to our repo's `.claude/settings.json` so the team gets `jj` for Escape. Claude Code ignores it. Bug?**

That is intended. `vimInsertModeRemaps`, the setting that maps a two-key INSERT-mode sequence to Escape in vim editor mode, is read from just three places: your user settings file, the `--settings` flag, and managed settings.

Claude Code ignores entries in a project's `.claude/settings.json` and in `.claude/settings.local.json`, which means a repository you check out cannot remap your keystrokes. Each teammate who wants the mapping can put it in their own `~/.claude/settings.json`:

```json
{
  "editorMode": "vim",
  "vimInsertModeRemaps": { "jj": "<Esc>" }
}
```